A loop reading one thread's events from `GET /v1/sessions/{sid}/threads/{tid}/stream` in Claude Managed Agents (beta) needs an exit point and a reason for the stop. A thread can go idle because it awaits input or because it paused at the session's shared budget (`budget_reached`), so the loop should inspect `stop_reason`, handling it the way it does on the session-level `session.status_idle`. The event that marks the exit and carries this field is `session.thread_status_idle`.